At a craft brewery, a batch-tracking tool has Claude run code over fermentation readings. Claude saves a merged table early on, the long job stops partway, and after the app resends it the table no longer exists.

The stop is `pause_turn` in the Claude Messages API: the server-side loop that runs server tools such as code execution hit its iteration limit. The turn's files belong to its container, and a continuation sent without that container's ID starts a new one, which loses them. Capture the ID and pass it along, as in this Python example:

```python
messages.append({"role": "assistant", "content": response.content})
if response.container:
    container_id = response.container.id

response = client.messages.create(
    model="claude-opus-5-6",
    max_tokens=4096,
    messages=messages,
    tools=tools,
    container=container_id,
)
```

Set `container_id = None` before the first request. If the request enables Resumable Messages (beta), continue the pause with its resumption token.